Why should a logistics coordinator spend time explaining background when what he wants is a finished decision doc about changing freight carriers? He knows the history, the people involved and the constraints, and none of it has been shared with Claude yet.

Anthropic's doc-coauthoring skill, a set of instructions in the anthropics/skills repository that guides Claude through writing documents with a user, answers this in the goal it sets for Stage 1, Context Gathering: "Close the gap between what the user knows and what Claude knows, enabling smart guidance later." In this stage the coordinator supplies the relevant context and Claude asks clarifying questions. The explanation comes first so that Claude can give him smart guidance in the later stages, when the sections are built and the document is tested.